**Style rules for Managed Agents code in a Rust repository**

These rules apply to code that uses Managed Agents (beta) through Anthropic's `anthropic` crate.

**Rule 1: import by resource.** A method's types are in the module under `anthropic::types::beta` that shares the resource's name. Creating a cloud environment with limited networking needs one import statement:

```rust
use anthropic::types::beta::environments::{BetaCloudConfigParams, BetaLimitedNetworkParams, EnvironmentCreateParams};
```

Agent and toolset params come from `agents`, and vault types come from `vaults`.

**Rule 2: verify names.** An author who is unsure of a binding checks the crate's `api.md` or source code and does not guess.

**Rule 3: respect the position of `.build()`.** With `AgentCreateParams::builder()`, write `.name(...)` and `.model(...)` first and then call `.build()`. Set `.system(...)` for the system prompt and `.add_tool(...)` for the toolset on the built value.

**Rule 4: keep network settings and web tools in their own places.** The network that an agent may use is described on the environment, as the argument to `BetaCloudConfigParams::new().networking(...)`. Whether web fetch and web search are on or off is described on the agent, through `.add_config(...)` calls on its toolset. A pull request that changes either one should say which of the two it means.

**Rule 5: check the cloud client.** Code that runs through a cloud platform client may rely on Managed Agents methods only when that client is `platforms::aws` or `platforms::google_cloud`. The crate's remaining cloud platform clients do not have the methods, so a helper shared across clients cannot assume that they are present.